**The e2e tests for the Claude Agent SDK for Python keep timing out on my machine. Where should I look?**

Look at your API key and your network. The troubleshooting advice in the `e2e-tests/` README names two things to check when tests time out. First, confirm that your Anthropic API key is valid and has quota available. Second, make sure that your machine has network connectivity to api.anthropic.com, since these end-to-end tests make actual API calls to Claude. A key that was never set shows up differently: in that case the tests fail with "ANTHROPIC_API_KEY environment variable is required".